**Decision guide: the Claude Messages API result is not a finished answer**

Two questions sort out what happened and what to do.

**Did the request fail?** An HTTP status in the 4xx or 5xx range means the request could not be processed, and the response holds error details. Otherwise you have a successful response containing a message, and its `stop_reason` field records why generation ended.

**Which stop reason came back?**

- **`max_tokens` or `model_context_window_exceeded`:** The text is incomplete. Either continue generation from where it broke off, or tell the reader by attaching a line such as "[Response truncated due to max_tokens limit]" for the first value and "[Response truncated due to context window limit]" for the second.
- **`pause_turn`:** A loop running server tools hit its iteration limit. Continue in a bounded loop of, say, five requests (`max_requests=5` in a Python helper). Start with `container_id = None` and pass `container=container_id` on each call. Return as soon as the stop reason differs from `pause_turn`. Otherwise append the content as an assistant message and update `container_id` from `response.container.id` when a container is present. Once the attempts run out, return the most recent response.
- **`schema_enforcement_failed`:** Output from structured outputs or strict tool use did not fit your schema, a rare event that models later than Claude 5.5 can flag. Keep nothing from this response, and execute none of the tool calls in it.

**One condition changes the route.** When a request turns on the Resumable Messages beta, follow that feature's procedures for the truncation and pause values above. In particular, a paused turn resumes through its resumption token, and sending a continuation with the feature enabled but no token can produce a 400 error.